`claude_code_self_hosted_runner_environment_secret_expiration_timestamp_seconds` gives the Unix time at which a Claude Code self-hosted runner's environment secret expires. The runner is the process that executes cloud sessions on your hosts, and no runner can register with an expired secret, so create a new one on the environment's **Configuration** tab before that time. This Prometheus metric requires v2.1.346 or later and is absent on a runner started with a work order. Self-hosted environments are in public beta on Team and Enterprise plans.